**Q: Our web app lets the host kick off a Zoom meeting, and the Meeting SDK keeps throwing 4003 at that step. What does that point to?**

Error 4003 Invalid Parameter is common on Web "start" flows, which is the step you're describing. The Meeting SDK Signature Playbook in the partner-built Zoom plugin for Claude attributes it to a role mismatch or to missing host requirements. Check first that the signature's `role` is `1`, which means start as host, since `0` means join as attendee. Then check the host side of the request: the playbook notes that host start flows often need a ZAK, so a missing ZAK is a likely gap. It says "often", which leaves room for start flows that don't need one.